A non-lawyer can view a status report or tracking view of open compliance gaps in Anthropic's regulatory-legal plugin without passing any attorney check. Closing a gap or producing a compliance certification is different. For a user whose Role is set to Non-lawyer, Claude is instructed to ask whether an attorney has reviewed the matter and to go no further unless the answer is an explicit yes. The instruction comes from the compliance-certification gate of the plugin's gap-surfacer skill, published in the claude-for-legal GitHub repository.